**Can you list the objectives that `/claude-api hillclimb` offers, and say which one it suggests first?**

Hill-climbing means running a fixed eval on your Claude-powered app, reading the failures, changing something and running again. The loop can aim at one of four goals:

1. Raise the headline metric, the eval's main quality score.
2. Cut cost per request.
3. Cut latency.
4. Move to another model and recover the headline metric on it.

The cost and latency goals come with a condition: the headline metric has to stay within noise of its baseline value. Raising the metric carries the recommendation when the eval is new and the score has obvious room to grow. An app whose quality is already fine can pick one of the efficiency goals.